After a colleague left, Rafael replaced the signing key that his travel agency uses to publish its Model Context Protocol (MCP) server. He added the new entry to the domain's DNS settings, left the old one in place as a fallback, and now verification fails.

The old entry causes the failure. DNS authentication for the official MCP Registry, which is currently in preview, relies on a TXT record on the domain apex (the bare domain, such as `example.com`) that holds the public key, for example `v=MCPv1; k=ed25519; p=${PUBLIC_KEY}`. When keys are rotated, the previous TXT record must be removed from the apex, because a stale record left behind is tried first and makes verification fail.

Rafael deletes the earlier record, keeps the one that matches his new key pair, and logs in again with `mcp-publisher login dns`.